No tool call should still be using the browser at the moment a custom driver for Claude's beta browser toolset closes it. Anthropic's example arranges this by running the base class's shutdown before touching its own backend (your browser wrapper), which it closes only when `backend.closed` is false. Python expresses the first step as `super().close()`. In the TypeScript SDK the same step is `await super.close()`.

```typescript
override async close(): Promise<void> {
  await super.close();
  if (!this.backend.closed) {
    await this.backend.close();
  }
}
```